Customers on the Claude API or on a consumption-based Enterprise plan had full access, at the time of its announcement, to the model that Anthropic called the most capable it had opened to all customers. Those on subscription plans were to receive it in stages, on a schedule given in Anthropic's announcement. The model released this way was Claude Fable 5, whose model ID is `claude-fable-5`.